**Q: On Claude Opus 4.6 I could run `medium` and fix thin answers by rewording the prompt. Should I handle Claude Opus 4.7 the same way?**

Change the effort level first. Claude Opus 4.7 follows effort levels more strictly than Claude Opus 4.6 does, most noticeably at `low` and `medium`. At those lower levels it confines itself to what was asked and doesn't go beyond the request.

So when reasoning on a complex problem looks shallow on Claude Opus 4.7, raise effort rather than prompting around it. For most intelligence-sensitive workloads, `high` is the suggested minimum on this model. In a Messages API request, the change is one field:

```json
{"model": "claude-opus-4-7", "output_config": {"effort": "high"}}
```